# Questions and answers on the forecast numbers in Clinical Trial Forecast

**Who compiles the summary statistics?**
Claude does, under the prompt `clinical-trial-forecast/prompts/sim_finalize.md` of the Clinical Trial Forecast skill in Anthropic's `anthropics/life-sciences` GitHub repository. The prompt gives it the role of a quantitative scientist describing an already accepted Monte Carlo simulation to publication grade for the report. The statistics accompany the architecture's stages and mathematics, the parameters with their evidence anchors and the standard forecast figures.

**What shape does `summary_stats.json` take?**
It is `{"metrics": [...]}`, and each metric has these fields:

```
{name, value, ci95_lower, ci95_upper, unit, category, is_headline, note}
```

**Which success probabilities must it contain?**
At a minimum it has overall PTS (the simulated probability of success) with its 95% Monte Carlo interval, efficacy-only PTS, the probability of operational failure, conditional power at point estimates and the reference-class base rate. Any second-trial or head-to-head probability that the model reports is included too.

**Which effect sizes?**
For every primary or co-primary endpoint it gives the median and 95% interval of the true placebo-adjusted effect. It adds the observed effect conditional on success, P(true effect > 0), P(true effect < half the phase 2 estimate) and, if known, P(true effect below the powered-for effect).

**Which figures show what success depends on?**
`tornado.png` sorts key parameters by the swing in PTS between their 10th and 90th percentiles, and `pts_vs_n.png` varies a sample-size multiplier. `pos_sensitivity_curve.png` shows conditional probability of success as the true effect on the primary endpoint changes. `endpoint_binding.png` reports each endpoint's chance of succeeding and of being the binding constraint. The heatmap `epistemic_decomposition.png` crosses quintiles of the true effect with quintiles of the control rate to tell a "weak drug" from an "unlucky trial".